**Q: Are there setups where Claude Desktop just doesn't enforce read-only folders in an SSH remote session?**

Two are worth checking first. The `mode` value on an `allowedWorkspaceFolders` entry, which you set to `ro` to make a folder read-only for Claude, isn't enforced when the host runs Windows. It also isn't enforced for an entry that is, or contains, the SSH user's `~/.claude` folder. The home folder `~` is the obvious example, since `~/.claude` sits inside it. In that second case, list narrower folders that leave `~/.claude` out. For a folder that must not change, keep the SSH user from writing to it with the host's file permissions.